"Matter-specific overrides" is a heading in the `matter.md` template of the matter-workspace skill, part of the corporate-legal plugin in Anthropic's claude-for-legal repository. It holds "Any deviation from the practice-level playbook that applies to this matter and only this matter." The template illustrates it with three placeholder examples, covering a limitation-of-liability (LoL) cap, tone and governing law:

```markdown
- [e.g., "LoL cap: client requires 24 months, not house standard 12."]
- [e.g., "Tone: relationship-preserving — counterparty is a strategic partner."]
- [e.g., "Governing law: must be English law, not Delaware."]
```